How you choose where Claude runs on Google Cloud depends on who manages the offering. If Google manages it, the region follows from the endpoint URL or inference profile, the same arrangement Amazon Bedrock has. If Anthropic manages it, the request itself can state the geography. That request-level control on Claude Models on Google Cloud (Anthropic managed) is the `inference_geo` parameter, supported on Claude 4.6 and later.